An open-source maintainer, Jonas, has a build that downloads a raw config file from GitHub, a source archive from GitLab and a library from Bitbucket. He worries that a Claude Code cloud session will block all three.

The default allowlist covers each service when the cloud environment is on **Limited** network access with **Allow package managers** checked, as new environments are. For GitHub, the allowed hosts include github.com, api.github.com, raw.githubusercontent.com, codeload.github.com, gist.github.com and npm.pkg.github.com. GitLab entries include gitlab.com and registry.gitlab.com, and Bitbucket entries include bitbucket.org and api.bitbucket.org.

Jonas can compare the hostnames in his build against these and leave the network settings alone where they match. Organizations with the unified HIPAA configuration applied should check that configuration's network rules for their reachable domains.